**We keep our Claude plugins in a repo with CI. I'd like the pipeline to ship new versions itself, and my manager wants a list of every plugin we have. Is there an API for either?**

The Plugins API handles both. As of December 14, 2026, the day it came out of beta, Claude Enterprise organizations could use it for three jobs. They could take inventory of their plugins, which gives your manager the list. They could publish new plugin versions from their own pipelines, which covers your CI job. They could also control who can use each plugin. From that date the `ce-plugins-2026-09-01` beta header was no longer required, but a request without it must include a valid `anthropic-version` header.